**Our cleanup job treats a `404` from the claude.ai project tag endpoints as "project deleted" and drops the record. Safe?**

No. A project in the new projects experience can be protected so that people can use it only on a device that they registered as trusted. An Admin API key isn't tied to a device, so requests for that project's tags return the same `404` error as for a deleted project.

The protected project still exists and keeps its tags. You also can't filter these cases out with another call, because no API shows which projects are protected. Treat a `404` from these beta endpoints (header `ce-project-tags-2026-10-09`) as "deleted or protected" rather than proof of deletion.